**Does a Skill workflow need scripts?**

Any complex process with several steps can be run from a checklist in an Agent Skill's `SKILL.md` instructions, whether or not code is involved. One example consists entirely of reading and analysis. It starts with the documents in `sources/`, moves to themes that repeat and points where the documents agree or disagree, and confirms that major claims are really present in the material. A summary by theme follows (main claim, supporting evidence, conflicting viewpoints if any), and a citation check ends it. Anthropic titles this example the research synthesis workflow.